**Q: If I set `CLAUDE_CODE_DISABLE_CFC_PROMPT` while using Claude Code in VS Code, I believe I lose the Chrome instructions but keep the browser tools. Have I got that straight?**

You have, for Claude Code 2.1.314. That version changed `CLAUDE_CODE_DISABLE_CFC_PROMPT` so that it also stops the VS Code extension from adding the Claude in Chrome instructions to a session's messages. The browser tools stay available. The distinction is between the instructions and the tools: the extension no longer inserts the Claude in Chrome instructions into the session's messages, while the browser tools remain there to be used. This change is listed for VS Code.